**We're moving off the direct Claude API onto a cloud-hosted Claude offering. Do we lose OpenTelemetry export, and how would we get at the settings?**

Export is stable on three platforms: the Claude API, Claude Platform on AWS, and Claude Models on Google Cloud (Anthropic managed). If you move to either of those two cloud offerings, the feature is available. What differs is how you reach destinations, the records of where spans go and how to authenticate.

On Claude Platform on AWS, you sign in to the Console through the AWS Console.

On Claude Models on Google Cloud (Anthropic managed), your IAM role sets what you can do:

- `roles/claude.admin` lets you open the Console and add and change destinations.
- `roles/claude.user` lets you view destinations with the API.